**Store access and database copies**

Access to the file store, the bucket or directory that holds file contents for the preview Files API, should belong to one self-hosted Claude Managed Agents deployment and no other. The danger comes from database copies. Any server running on a copy of the deployment's database is able to delete the files, and a staging server is a typical case.